Hannah opens the notes folder of her warehouse-planning agent and finds whole chat transcripts, dozens of vaguely named files, and an API key that someone pasted during a test.

Her agent uses the Claude memory tool (`memory_20250818`), the client-side, file-based store under `/memories` on the Claude API, and the folder needs different habits. Memory files should hold task-relevant patterns rather than conversation history. They should sit in a clear directory structure with descriptive names, in the style of `/memories/concurrency_patterns/thread_safety.md`, and be reviewed and cleaned up periodically.

Three things are to be avoided: storing sensitive information such as passwords, API keys or PII, letting memory grow unbounded, and storing everything indiscriminately. Since her application controls the storage, Hannah can remove the key and the transcripts herself and plan regular reviews. The Claude Cookbook tutorial for Claude Sonnet 4.6 (May 22, 2025) described memory as in beta.